At least 3-5 alternative approaches should be critically evaluated, according to a self-check in Anthropic's Bio-Research plugin. The check guards against confirmation bias, which takes hold fast when a scientist reveres a new idea rather than doubting it. Researchers are advised to regard fresh ideas as leeches after their time, to "Look for the warts," and to grow several ideas side by side so they can comparison shop. In the plugin's scientific-problem-selection skill, this pitfall is named "Jumping on the First Idea."